Viktor switched his Python agent to the `claude_code` preset, the Claude Code CLI's system prompt, expecting that alone to pull in the project notes in his repository and the personal notes in his home directory. It isn't what decides the matter.

In the Claude Agent SDK, CLAUDE.md files (persistent context and instructions for Claude) are loaded according to setting sources, not the preset. The `'project'` source reads `CLAUDE.md` or `.claude/CLAUDE.md` from the working directory. The `'user'` source reads `~/.claude/CLAUDE.md`. Both are on by default, but Viktor had listed his sources explicitly, so he needs to name each one he wants:

```python
options=ClaudeAgentOptions(
    system_prompt={"type": "preset", "preset": "claude_code"},
    setting_sources=["project", "user"],
)
```

The TypeScript option is called `settingSources` and takes the same values.